Reviewing a usage export, the operations lead of a small consultancy sees a row named `serena` and wonders where that plugin came from. The bare name says nothing about its origin.

The Claude API's beta Get Plugin Usage endpoint, `GET /v1/organizations/analytics/plugins`, returns a second name field that his export dropped. `qualified_plugin_name` holds the plugin name and the marketplace name together:

```json
{
  "plugin_name": "serena",
  "qualified_plugin_name": "serena@claude-plugins-official"
}
```

Here the plugin is `serena` and the marketplace is `claude-plugins-official`. He should add that column to the export and let it be empty, because the field is null when the combined name isn't known. Falling back to `plugin_name`, which is always a string, keeps those rows labelled. The request needs an API key with the `read:analytics` scope.